When a Model Context Protocol (MCP) client installs a local server with one click, you should see the exact command displayed before anything executes. Clients with one-click installation are obliged to show it, and the obligation comes from SEP-1024. Seeing the command is not protection in itself, because the dialog is useful only if you can recognize what matters in what you are being asked to approve.